**Q: I'm new to maintaining the Claude Agent SDK for Python and need to ship a minor version bump. How do I pick the version number myself?**

Use the manual release. It is meant for cases that need a specific version number, such as minor or major bumps, or changes that are not a bump of the bundled CLI. In the anthropics/claude-agent-sdk-python repository on GitHub, go to **Actions → Publish to PyPI**, which is the `publish.yml` workflow, and click **Run workflow**. Then enter the version you want with no leading `v`, for example `0.2.0`. The `v` prefix belongs to the git tag format, `vX.Y.Z`, and is left out of this input.